A stop can arrive while a sandbox is still being built. The openshell-policy dispatcher, which starts workers for Claude Managed Agents sessions in NVIDIA OpenShell sandboxes, handles this by looking for a stop once more immediately before launching the worker, so no worker runs. Undoing a stop has a price: the session loses its own grants and its `/workspace`, because a sandbox stripped of the base rules gets replaced instead of reused. The command that lifts the stop, given the same scope, is `agentpolicy resume`.